**UniProt Q9BQ51 (human PD-L2) in binder-gauntlet**

UniProt Q9BQ51 is human PD-L2, the closest paralogue of PD-L1. Its IgV domain is the optional paralogue or counter-target control in the PD-L1 reference panel of binder-gauntlet, a skill in anthropics/life-sciences, and the domain boundaries are chosen from the UniProt annotation. For species cross-reactivity, which is the gauntlet's check A6, the mouse and cynomolgus PD-L1 IgV domains from UniProt are added in the same way.